**Q: So, kind of a lazy idea: as work items come in, append each `secret` to one shared file that all of our sandboxes mount, and let each worker look up its own. Any harm?**

Don't do that. In Claude Managed Agents (beta), the `secret` that a claimed work item can carry (`Secret` in C# and Go) is issued by Anthropic for one session. It belongs only in the sandbox that serves that session, and a shared file would expose it to all of them. It also must never be logged.

The value does two jobs. When the item carries it, the worker running the session authenticates with it, and the worker needs it to mount memory stores. Deliver it per sandbox by setting `ANTHROPIC_WORK_SECRET` in that one sandbox's environment.